**I own our Claude Enterprise organization and want no new scheduled runs for anybody. Is there a single switch, and does it catch everything?**

There is a switch, with one gap. As an owner, go to claude.ai, open **Organization settings**, then the **Capabilities settings** page, and find the **Remote sessions** section. Turning off the **Scheduled tasks** setting there stops new cloud scheduled task runs for every member. You need this because the IP allowlist (beta) alone lets a blocked user's scheduled tasks keep starting runs. The gap is Slack: scheduled tasks belonging to Claude in Slack can continue to run after the setting is off.